Study Design and Study Population are Sections 4 and 5 in the fixed table of contents of the clinical-trial-protocol skill, a Claude Code skill in Anthropic's anthropics/healthcare repository. Study Design contains 4.1 Overall Design, 4.2 Scientific Rationale for Study Design, 4.3 Justification for Dose and 4.4 End of Study Definition. Study Population contains 5.1 Inclusion Criteria, 5.2 Exclusion Criteria, 5.3 Lifestyle Considerations, 5.4 Screen Failures and 5.5 Strategies for Recruitment and Retention.